**Archive Federation Rule is idempotent**

The Archive Federation Rule endpoint of the Claude API is idempotent, which means it can be repeated for the same federation rule. When `POST /v1/organizations/federation_rules/{federation_rule_id}/archive` is called on a rule that is already archived, the response returns the rule with its original `archived_at` timestamp. The repeated call does not move that timestamp forward, so `archived_at` continues to reflect the first archive of the rule and not the latest request.